**True or false: five claims about SDK browser drivers**

These statements concern drivers for Claude's browser toolset, in beta in the Python and TypeScript SDKs. A driver subclasses `BetaAbstractBrowserToolset20260801` and operates the browser through `backend`, your own automation wrapper.

**"`input.url` in `navigate` is always a web address."** False. It may be `"back"`, `"forward"` or `"reload"`, and the member must handle those values alongside URLs.

**"The URL policy tidies a URL before `navigate` gets it."** False. Once allowed, the URL arrives as Claude wrote it. An example policy treats a schemeless URL as `https://`, and the example `backend.goto` adds that prefix in the same way.

```python
page = self.backend.goto(input.url, input.tab_id)
return BetaBrowserNavigateResult(url=page.url, status=page.status, title=page.title)
```

**"A screenshot result has the same field names in both languages."** False. `data`, the base64-encoded PNG, is shared, but Python writes `BetaScreenshotResult(data=data, media_type="image/png")` while TypeScript spells the second field `mediaType`.

**"`left_click` can finish without returning anything."** True. It clicks `input.target` in the tab named by `input.tab_id`, and the model, such as `claude-opus-5-6`, receives "Clicked." as the result. TypeScript declares it as `protected override async left_click(ctx, input): Promise<void>`, with the underscore intact.

**"Cleanup looks identical in Python and TypeScript."** False. Python code uses the driver as a context manager, where `url_policy` is your URL policy function:

```python
with MyBrowser(backend, url_policy=url_policy) as browser:
    ...
```

TypeScript code closes the driver explicitly once the run ends or fails:

```typescript
const browser = new MyBrowser(backend, { urlPolicy });
try {
  // run the agent
} finally {
  await browser.close();
}
```